**A failed removal in the server log**

Finding a failed removal with a credential's ID in the log of your self-hosted Claude Managed Agents server means there is a secret for you to delete by hand. Deletion in your secret manager didn't go through, although the API request still succeeded. The hosted service purges secrets on archiving, so this manual check is specific to archiving or deleting vaults and credentials on a self-hosted server that uses a secret manager.